Oluwaseun, a platform administrator at a media company, wants token totals per model, yet the model column in his export is empty.

His export reads the legacy Get Messages Usage Report endpoint. Each result item carries nine dimension fields: `account_id`, `api_key_id`, `context_window`, `inference_geo`, `model`, `service_account_id`, `service_tier`, `speed` and `workspace_id`. Each is `null` unless the request groups by it, so he adds `group_by[]=model` to the query.

Populated values look like `"claude-opus-5-5"` for `model`, `"global"` for `inference_geo`, `"standard"` for both `service_tier` and `speed`, and `"0-200k"` for `context_window`, which is a class label rather than a literal range.

Some fields can stay `null` even when grouped: `workspace_id` for the default workspace, `api_key_id` when no API key was used, and `account_id` or `service_account_id` when no such account made the request. New integrations should use `GET /v1/organizations/analytics/usage`.